The bucket used by Enterprise Frontier Safeguards (EFS, beta) on Claude Models on Google Cloud (Anthropic managed) is where costs arise. Anthropic charges nothing for EFS itself, while your cloud provider bills storage, reads, writes and key operations, plus network transfer where it applies. Settle on the cloud account and region before setup begins. Anthropic reads and writes the bucket from its own regions, which can influence transfer costs.